Cost reports are available from two places to an Enterprise Admin API key. The Usage and Cost Analytics API offers them beside token usage reports, and the Claude Enterprise Analytics API offers them beside engagement, adoption, and usage reports. Whichever of the two a monthly summary draws on, the key needs the same scope (the permission selected for it), which is `read:analytics`.